**Q: One Claude API call in our sandbox depends on a subsidiary's key, and we can't relocate it. Does Claude Managed Agents offer any escape hatch?**

Managed Agents (beta) has a trusted organizations list for this case. The session's organization, meaning the one that runs the session, adds the subsidiary, and the subsidiary's access tokens and API keys then work in your sandboxes the way your own do.

Weigh the risk first: malicious code in a sandbox can send your data to a trusted organization, so list only organizations you trust with everything in your sandboxes. Trust also doesn't cover calls that fail from `limited` sandboxes with a key from any organization, or calls that trigger another organization's Claude Code routine. Some organizations, such as those on Claude Platform on AWS, can't use the list.